"A non-lawyer issuing a hard no on the AI plugin's behalf, without an attorney in the loop, is the mirror failure of a non-lawyer issuing a hard yes." On that reasoning, and because a mistaken rejection is consequential and the business will object whatever the triage says, a NOT APPROVED result that ends a proposed AI use case needs an explicit yes on attorney review when the user is a non-lawyer. This symmetric check is written into the use-case-triage skill of the ai-governance-legal plugin, found in anthropics/claude-for-legal.